**Q: When did Anthropic add a way for the Claude API to choose fallback models on its own, and is it fully released?**

Anthropic announced it on July 24, 2026, as a beta feature rather than a general release. The change gave the Claude API's `fallbacks` parameter a default mode. A fallback model is the model on which the API retries a request that was declined, and the default mode applies the fallback models that Anthropic recommends. Those recommendations are organized by refusal category, so the model used for a retry depends on the category of the refusal. Anthropic's changelog entry for the feature is titled "Let the API pick the fallback model after a refusal" and lists it under Safeguards for API accounts.